Limble MCP setup, as given in the Claude for Manufacturing `custom-connector` skill, begins with a Limble Super User generating an API key at Settings → Configuration → API Keys. The secret is shown once. The client ID and secret are sent as two headers:

```
Limble-Client-ID
Limble-Client-Secret
```

Their values are set in the environment the connector runs in, under these variable names:

```
LIMBLE_CLIENT_ID
LIMBLE_CLIENT_SECRET
```

The skill has Claude quote these steps from the Limble row of `reference/known-systems.md`.